**Q: In my tests, fetching the whole transcript in the Zoom Video SDK for Web hands back the records immediately. Safe to treat it as always synchronous?**

No. `getFullTranscriptionHistory()`, a method of the transcription client from `client.getLiveTranscriptionClient()`, returns the full transcription history, but it may return a Promise for large histories of 100,000+ records. Code has to handle both return types. The transcription guide in the partner-built Zoom plugin for Claude checks `history instanceof Promise`, awaits the value when it is a Promise, and otherwise uses it directly. Here `displayHistory` stands for your own rendering function:

```javascript
const history = transcriptionClient.getFullTranscriptionHistory();

if (history instanceof Promise) {
  const records = await history;
  displayHistory(records);
} else {
  displayHistory(history);
}
```